One model separates the two compaction lists on the Claude API, on Claude Platform on AWS and on Claude Models on Google Cloud (Anthropic managed). Take whichever models a platform supports for Messages API threshold compaction, and its Managed Agents compaction (both in beta) supports those plus one more. For a Haiku model on the Messages API, the supported version is Claude Haiku 5.5. The extra, Managed Agents-only model is Claude Haiku 4.5.